Ingrid schedules shipments for a team spread over several continents and prefers to state the time zone herself in each request, without the app supplying her own. Her manager asks IT whether the whole company could work that way.

Claude Desktop on third-party platforms (3P) tells Claude each user's time zone, and version 20.10192.0 or later offers two ways to hold it back:

* **One user**: Ingrid turns off the **Location metadata** switch in **Settings > Privacy**.
* **Everyone**: the administrator sets `locationMetadataEnabled` to `false`. Users then see the switch off and can't turn it on.

IT updates devices before setting the key, since an earlier version doesn't recognize it. There are limits: Code sessions on an SSH host that started before the change are an exception, and in a task or Code session on the user's computer, Claude can still read the time zone from the clock.